The Rate Limits API on Claude Platform does two jobs. It reads the rate limits configured for an organization and for its workspaces, and it sets rate limits for workspaces. A separate administrative API, the Claude Code Analytics API, covers different ground: it monitors developer productivity and the adoption of Claude Code, rather than rate limits.